**Messages API streaming compared with Text Completions streaming**

Messages API streaming responses from Claude can contain multiple content blocks, and those blocks can be of varying types. That structure makes the format more complex than Text Completions streaming. The comparison is drawn from a reference answer in the evaluation set of the Claude Cookbook guide "Retrieval augmented generation", published by Anthropic on July 2, 2024.